An organization's primary owner cannot be signed out by any API key or token on the Claude platform. If `POST /v1/organizations/users/{user_id}/sign_out` targets that member, the beta organization Users API reports the refusal with HTTP status 400. The error code it uses for this case is `cannot_sign_out_primary_owner`, whose details type is `BetaCannotSignOutPrimaryOwnerErrorDetails`.